Before touching any setting, a cautious criminal defense professor wants to know whether Claude will overwrite something without showing him the effect first.

The `/legal-clinic:customize` skill, in the legal-clinic plugin of Anthropic's anthropics/claude-for-legal repository, lays out five steps for Claude. It reads the config that holds the clinic profile. It shows a grouped map of the profile with a one-line summary of each current value. It asks what the user wants to change. It makes the change, and then it closes.

The fourth step answers his worry. Making the change means showing the current value, asking for the new value, explaining what changes downstream, confirming, and only then writing to the config. The closing message begins: "Done. Your next output will reflect the change."